**How to count tokens for a request that bills a linked customer**

Linked billing lets your app charge Claude API requests to a customer's own Claude organization. It's part of Claude Platform OAuth and is in beta. A request states who pays through the `billing_policy` field. If you count tokens before you send a message, you can leave that field in place.

1. **Build the request with `billing_policy` set** to reflect whoever should pay for the message.
2. **Add the beta header `user-profiles-billing-2026-10-01`.** Beta headers are how the Claude API opens up experimental features and new model capabilities that aren't yet part of the standard API. This one is required on requests that send `billing_policy`, and on no others.
3. **Call `/v1/messages/count_tokens` without stripping the field.** When the header is present, the token counting endpoint accepts `billing_policy` and disregards it.
4. **Send the message to `/v1/messages`** with the field and the same header. On this call the field takes effect and decides which organization is billed.

Acceptance by the counting endpoint depends on the header. If your code sends counting calls through a different path than message calls, check that the path attaches `user-profiles-billing-2026-10-01` whenever `billing_policy` is in the body. A counting call that doesn't contain the field has no need for the header.